Before assigning reading to his staff, a museum's digital manager named Okoro wants to know whether one document will carry them from a first idea to sharing finished work, or whether it stops at the basics of teaching Claude a workflow.

Anthropic's "Complete Guide to Building Skills for Claude" says it runs from planning and structure through testing and distribution. A skill is a folder of instructions that teaches Claude a specific task or workflow, and the guide lists four things readers will learn about building one: technical requirements and best practices for skill structure; patterns for standalone skills and MCP-enhanced workflows; patterns Anthropic has seen work well across different use cases; and how to test, iterate on and distribute skills. It applies whether a skill is built for oneself, a team or the community, so Okoro's internal team project falls within its scope.